"Using Haiku as a sub-agent", a Claude Cookbook recipe in Python (March 13, 2024), confirms that code exists before running it. Here `generated_response` is the text from Claude Opus 5.5, and `extract_code_and_response` is the recipe's helper that returns the code inside `<code>` tags (or `None`) along with the prose:

```python
matplotlib_code, non_code_response = extract_code_and_response(generated_response)
print(non_code_response)
if matplotlib_code:
    exec(matplotlib_code)
else:
    print("No matplotlib code found in the response.")
```

The `exec` call is there for demonstration only. Production systems should execute model-generated code in a sandboxed environment.